A developer maintains a program that has sprawled over time and wants to rewrite it in a sturdier language, but the team expects the job to take months. A comparable case appears in Anthropic's case study of the trading firm Jane Street. A researcher there had built a large Python application. He worked in two stages with Claude Fable. First he used it to refactor the application, organizing the sprawling code into a clean structure. Then he migrated the codebase to a more robust language, which took about one week. According to the case study, similar work would normally have taken a team months to complete.